A student in a course on enterprise software buying is writing about what finally decides a vendor's choice among AI models, once several perform well. Tabnine, an AI coding assistant, offers a clear case. It was impressed by Claude 3.5 Sonnet's coding performance, but according to Anthropic's case study, Claude's security posture is what sealed the deal. Tabnine applies strict criteria around safeguarding customer data when it evaluates LLMs (large language models). The case study calls those criteria a must for Tabnine's users in regulated industries and the EU. So the student's answer for Tabnine is specific: coding quality made Claude a strong candidate, and data protection decided the choice.